**`managed_agents_enabled`**

`managed_agents_enabled` is an update type in the Claude API's compliance activity feed, `GET /v1/compliance/activities`. It appears as the `type` of an entry in the `updates` array of a `ClaudeOrganizationSettingsUpdated` activity, and it records that the managed agents setting was changed for the organization. The entry's object is named `ManagedAgentsEnabled`. Its `current_value` (after the change) and `previous_value` (before the change) are each an optional boolean or null.

```json
{
  "type": "managed_agents_enabled",
  "current_value": true,
  "previous_value": false
}
```